**`ref`, `depth` and the `read_page` output cap**

`ref` limits a `read_page` call to one element's subtree, and `depth` limits how many levels of the accessibility tree come back, with a minimum of 1 and a default of 15. `read_page` is the member of the Claude API's browser use tool (`browser_toolset_20260801`) that returns that tree as text.

```json
{ "depth": 5 }
```

Your application's executor should stop the output at 50,000 characters and state in the text that it was capped; Claude then retries with a smaller `depth` or a `ref`. The API doesn't apply this cap for you.